An interrupted portfolio sweep in Claude Code does not have to survey its completed systems again: relaunching with `resumeFromRunId` serves their results from cache. Consistency across systems is handled separately, by having the workflow's own code compute the COCOMO index (a relative size figure) with one formula, from the metrics rows that the agents return. Both behaviors belong to the portfolio workflow that the code-modernization plugin's `modernize-assess` command runs in Portfolio mode.